Increased computational requirements were Anthropic's stated reason for charging more once a prompt passed 200K tokens. Above that threshold, input was priced at $6 / MTok and output at $22.50 / MTok, where MTok means one million tokens. At or below it, the rates were $3 / MTok for input and $15 / MTok for output. These were the Anthropic API prices for Claude Sonnet 4 published with its 1M token context launch in August 2025.